From a first implementation on Claude Opus 5.6, with prompts tuned by the Prompting Claude Opus 5.6 guidance and performance evaluated, a project can move in two directions. Toward efficiency, the team tries a more efficient model or lowers effort, the parameter that trades intelligence for speed and cost. Toward more capability, it moves to Claude Fable 5.2, but only when evals at `xhigh` or `max` effort still miss the mark on demanding reasoning or long-horizon agentic work. Claude Platform calls this path the capability-first approach.